**We're moving our Claude Platform MCP tunnel from Compose to Helm. Am I still supposed to run the setup commands by hand after each install?**

With Helm you can leave that to the chart. Its hooks and CronJobs run the setup component, the `setup` binary from the `mcp-proxy` image, in place of the `docker compose run --rm setup <subcommand>` calls you've been making. Two values the chart passes are worth knowing. For `--output` it uses `k8s-secret:<release>`, so the generated material goes into a Kubernetes secret named after the Helm release. For `--token-version`, the change-detection string that controls token rotation, it passes `1` as the initial value, the same starting value as the Compose example. MCP tunnels on Claude Platform are in research preview.